A consultant whose income swings from year to year wonders whether last year's tax bill gives him a target for this year's payments. The tax-season-organizer skill in Anthropic's Small Business plugin addresses this in the safe harbor note, the seventh section of its quarterly estimated tax summary.

The note reminds the business owner to ensure total payments meet 100% of prior-year tax. The figure rises to 110% if AGI (adjusted gross income) exceeded USD 150k. With a prior-year tax of USD 20,000, that means total payments of USD 20,000, or USD 22,000 if his AGI exceeded USD 150k.

The note comes right after the quarterly payment section and before the list of assumptions. The plugin states that it does not provide tax advice, and the summary's header marks it "For review by your accountant."